**Should I send back an error for webhook events I don't handle?**

*My instinct is a 400 for anything unexpected reaching my Claude Managed Agents worker endpoint.*

Anthropic's sample Python handler for self-hosted workers (beta) answers 200 instead. After verifying the delivery, it reads `event.data.type`, and any event other than `session.status_run_started` gets `{"status": "ignored"}` without starting work:

```python
if event.data.type != "session.status_run_started":
    return {"status": "ignored"}, 200
```

A matching event also ends in a 200, but later and with a different body. The handler waits for the queued work to finish and only then returns `{"status": "ok"}`. The sample reserves non-200 codes for two cases: 401 when signature verification fails, and 503 with `{"status": "shutting down"}` on cancellation.